**How a LlamaIndex ReAct agent is told to begin, call tools and finish**

`{"input": "hello world", "num_beams": 5}` is an acceptable Action Input (a tool's keyword arguments) for a LlamaIndex ReAct agent, while the same object in single quotes is ruled out because valid JSON is required. Replies have to open with a Thought. Two endings are allowed: "Thought: I can answer without using any more tools." followed by an Answer, or "Thought: I cannot answer the question with the provided tools." followed by "Answer: Sorry, I cannot answer your query." These requirements come from the ReAct agent's system prompt, which the Claude Cookbook's March 2024 Python notebook prints for its Claude-backed agent.